A nightly job at a property-management firm makes two calls to its own agent server: one opens a run, the next hands over the instruction. The developer would prefer a single call.

On a self-hosted Claude Managed Agents server, the request that creates a session can carry the first message in `initial_events`. With the Python SDK's beta sessions API, and `ANTHROPIC_BASE_URL` and `ANTHROPIC_API_KEY` set for the server:

```python
import os

from anthropic import Anthropic

client = Anthropic()

session = client.beta.sessions.create(
    agent=os.environ["AGENT_ID"],
    environment_id=os.environ["ENVIRONMENT_ID"],
    initial_events=[
        {
            "type": "user.message",
            "content": [
                {"type": "text", "text": "List the files in the working directory."}
            ],
        },
    ],
)
print(session.id)
```

`agent` and `environment_id` name the agent and the environment that the session needs. The agent begins working immediately. The printed ID begins with `sesn_`, and the job can keep it to follow the session or send later messages.